Small dimension labels keep getting missed when an architecture firm's review tool sends floor-plan drawings to Claude Sonnet 5.5. The same tool also submits dense energy-usage charts, and some values come back wrong.

Give the model tools to crop, zoom, or run code on the image. Claude Sonnet 5.5 reads dense charts and technical drawings markedly more accurately with them. How much they help depends on effort, the main control for how much the model thinks:

* On charts, the tools help at every effort level.
* On technical drawings, they help only from `high` effort up, and most at `xhigh` and `max`.

The firm should therefore run its drawing requests at `high` or above, since image tools at `low` or `medium` won't help there. A working tool definition is in the crop tool recipe at https://platform.claude.com/cookbook/multimodal-crop-tool.